**Our Claude API assistant answers questions about appliances. I suspect we send too much with each request, but what exactly am I hunting for in the code?**

Two kinds of bulky input deserve a search. The first is reference material: documentation or a manual inlined into every request. For an appliance assistant, check whether the full product manual is pasted in regardless of what the customer asked.

The second is media: images, PDFs or large files that enter the context at full size. Follow a customer's photo or a PDF from upload to request and see whether it arrives at its original size.

Both are structural facts about how requests are built, which usage reports don't show, so read the code for them even if you have measured token counts.